The cowork-plugin-customizer skill, from Anthropic's cowork-plugin-management plugin, declares a compatibility requirement: the Cowork desktop app environment, with access to the mounted plugin directories `mnt/.local-plugins` and `mnt/.plugins`. When Claude cannot find the directory of the plugin to be customized, the skill treats this as a sign that the user is likely running the conversation in a remote container. Its instruction in that case is to abort and tell the user: "Customizing plugins is currently only available in the desktop app's Cowork mode."